Short outlines worked fine in a screenwriting tool, which called `client.messages.create()` in Python. Then the developer added a full-season story bible, set `max_tokens=128000`, and began worrying that the connection wouldn't last until Claude finished.

For requests with large `max_tokens` values, the Anthropic SDK requires streaming to avoid HTTP timeouts. The streaming call delivers the response as server-sent events, and those events keep the HTTP connection alive while Claude writes. The tool doesn't have to display anything progressively, because `stream.get_final_message()` collects the events into the same complete `Message` that `client.messages.create()` returns.

```python
client = anthropic.Anthropic()

with client.messages.stream(
    max_tokens=128000,
    messages=[{"role": "user", "content": "Write a story bible for a ten-episode season."}],
    model="claude-opus-5-6",
) as stream:
    message = stream.get_final_message()
```